**Some of my teammates live in Claude Code, some write API code, and some only use claude.ai. Who among them can set up a custom Skill?**

Each group has a route. A custom Agent Skill packages domain expertise and organizational knowledge for Claude, and there are three ways to set one up:

1. Create it in Claude Code.
2. Upload it through the Skills API.
3. Add it in claude.ai settings.

So the Claude Code users can build Skills in that tool, the developers can upload through the Skills API, and the claude.ai users can work from settings. Once a custom Skill is available in a given environment, Claude uses it there automatically when it is relevant to the request.